The `requires data sharing` error is a 403 response from Claude Models on Google Cloud (Google managed), Google's Agent Platform offering of Claude. It answers requests to Claude Opus 5.6 for as long as data sharing stays off. Projects approved to use Claude Opus 5.6 with zero data retention are exempt. Clearing the error by enabling data sharing gives Anthropic access to your prompts to the model and its responses. If you need zero data retention, keep the setting off and contact your Google Cloud or Anthropic account team instead.